The "Guide written" confirmation is the brief message that `/legal-clinic:build-guide`, a skill in the legal-clinic plugin of Anthropic's claude-for-legal repository, shows after saving a supervisor's practice-area guide. It summarizes the configuration in four lines covering intake counts, the pedagogy posture, review routing and cross-plugin skills:

```markdown
- Intake: [N] custom questions, [N] red flags, [N] refer-out criteria
- Pedagogy: [posture default], with overrides for [list if any]
- Review gates: [summary of what routes to supervisor vs. student]
- Cross-plugin: [N] skills wired in
```